**Q: I keep seeing Cyera come up as a Claude customer. Who are they, and what do they use Claude for?**

Cyera is a large cybersecurity company based in North America. Its AI Security platform discovers and classifies data everywhere that data lives, and it knows which AI agents and identities can reach it. Anthropic's Claude Enterprise case study on Cyera, which lists AWS as the partner, describes Claude as the default way the company's roughly 1,500 employees work. The split follows the type of job: the R&D organization uses Claude Code, which is driven from the terminal, and everyone else uses Claude Cowork, which brings agentic capabilities to non-technical knowledge work.